Two environments of a car-dealership chat assistant break on the same code, which lowers Claude's workload for simple hours-and-directions questions. Staging calls Claude Fable 5 on the Claude API. Production calls Claude Opus 5 on Amazon Bedrock. Both send the `mid-conversation-output-config-2026-07-01` beta, and both receive a 400 with different text.

The code uses per-message effort, which sets a level through an empty system message and works only on certain models. Claude Fable 5 lacks it, so staging sees `output_config.effort requires a model that supports per-turn effort; this model does not`. On Amazon Bedrock, unsupported models return `Extra inputs are not permitted` instead, and so does Claude Opus 5. That wording resembles the missing-header error, but here the model is the cause. Claude Opus 5.5 supports the feature on both the Claude API and Amazon Bedrock.